**Q: My Claude Managed Agent is a do-anything assistant, so I figured I should enable web search and fetch just in case. Sound right?**

No, it's the reverse. Set `enabled` to true on `web_fetch` or `web_search` only when the job as described needs the web. A general-purpose or open-ended job doesn't meet that test, so both tools stay off. If you're building the agent for someone else, tell them how to switch the tools on.

In the PHP SDK (1.0.0+, beta namespace `Anthropic\Beta\Agents`), these entries belong in the `configs` array of `BetaManagedAgentsAgentToolset20260401Params::with()`:

```php
$configs = [
    BetaManagedAgentsWebFetchToolConfigParams::with(enabled: false),
    BetaManagedAgentsWebSearchToolConfigParams::with(enabled: false),
];
```

Should the job later be defined so that it requires the web, change `enabled` to true on the tool it needs.